**Reveal Tunnel Token and Rotate Tunnel Token**

Reveal Tunnel Token and Rotate Tunnel Token are the two token operations among the Claude API's organization MCP Tunnels endpoints. Each uses POST, and each is deprecated. Their paths differ only in the last segment, which follows `{tunnel_id}`, the placeholder for the tunnel's ID: `reveal_token` for Reveal Tunnel Token and `rotate_token` for Rotate Tunnel Token.

```
POST /v1/organizations/tunnels/{tunnel_id}/reveal_token
POST /v1/organizations/tunnels/{tunnel_id}/rotate_token
```